**claude.ai says "The encryption key couldn't be added." What should I have seen, and what now?**

On Claude Enterprise, clicking **Add** for a customer-managed encryption key (CMEK), such as a Google Cloud KMS key, starts a check that can take up to 30 seconds. The message you got is the failure result. Find the cause and retry. A missing `anthropic-org-<ORGANIZATION_UUID>` label with the value `true` is one thing that makes verification fail.

A successful check shows **Encryption key configured.**, and you finish by clicking **Done**. From that point on, the key protects newly written data, and it can't be removed or replaced. Tell your users which features changed, since adding the key affects everyone in the organization.